**The interns' workspace limit didn't contain their spending**

At a museum's digital department, a group of interns prototypes audio-guide scripts with Claude. Their manager created a workspace for them with a low spending limit, then found charges from the group in a different workspace.

This follows from how access works on Claude Models on Google Cloud (Anthropic managed), the Claude API run by Anthropic and reached through a Google Cloud project. IAM roles granted on the project let a team use every workspace in it, so a workspace limit alone isn't enough to restrict one team.

The fix is to give the interns their own Google Cloud project and set a limit for that project's Anthropic organization. That is done with **Monthly spend limit** in the Claude Console at `platform.claude.com/spending/spend-limits`, which requires at least one recipient for spend limit emails.